A request with a long prompt can count for more in Claude for Government when the model it goes to charges a higher price for long prompts. Release 2026.10.07.1 began applying that higher price, for models that have one, in three places that count usage: the usage limits, the spend caps and the usage pages.